**Which command manages which MCP task in Claude Code**

Once MCP (Model Context Protocol) servers are set up in Claude Code, each routine task has its own command. To see everything you have configured, run `claude mcp list`. For the details of a single server, such as one named `notion`, run `claude mcp get notion`. Dropping that server takes `claude mcp remove notion`. If you are already working within a Claude Code session and want to check server status, enter `/mcp` there.